The Floot plugin has tools for previewing an app, publishing it and checking status. Its preview tools are `get_preview_url` and `navigate_preview`. Publishing is covered by `publish_app` and `get_publish_status`. The same group includes `get_job_status`, `get_logs` and `cancel_request`. Floot is a Claude marketplace plugin for building and hosting websites and mobile apps, and its listing names all seven tools.